**Two pages of a customer inquiry give different values. What gets logged by the Claude for Manufacturing intake skill?**

The `customer-inquiry-intake` skill in Anthropic's Claude for Manufacturing plugin puts the conflict in its ambiguous register, the list for fields where two sources disagree. Each entry records the line, the field, every value found with its source, and why the difference matters. The skill's registers reference gives a delivery-date example: "Required delivery: 3 November on page 1, "week of 10 November" on page 2. A week decides whether current shop load can absorb it." Both dates appear with the page each came from, and the final sentence explains the consequence of the gap. That gives the estimator, who usually makes the decision, the competing values and the stakes in one entry.